**We're a Claude Console org, and I was told the Usage and Cost Analytics API is the only place with per-user Claude Code numbers. Is that right?**

There is a second source. Claude Console organizations can also call the Claude Code Analytics API, which reports each user's Claude Code activity together with an estimated cost. Read that cost figure as an estimate.

The other route is the Usage and Cost Analytics API, which is in beta: call its cost endpoint, `GET /v1/organizations/analytics/cost`, with `products[]=claude_code&group_by[]=actor` to get Claude Code cost for each actor (the identity that made the requests). Reach for the Claude Code Analytics API when you want a user's activity as well as a cost estimate.